**Does the MCP tunnel chart's setup work happen in the background after Helm finishes, and do I clean up its Job afterward?**

No on both counts. With programmatic access, the Anthropic Helm chart for MCP tunnels (Claude Platform, research preview) runs its setup component as a Helm pre-install hook Job. That component fetches the tunnel token, generates the CA and registers it with Anthropic, and `helm install` blocks until it has completed. When the Job succeeds, Helm deletes it automatically, leaving no Job for you to remove. Should `helm install` instead exit with a hook error, go to the MCP tunnels troubleshooting topic named "Setup component authentication failures".